# Annotated listing: a workflow-enabled agent in the Python SDK

The call below creates a Claude Managed Agents (beta) agent that can use dynamic workflows. The `multiagent_20261001` type it relies on is unavailable on Amazon Bedrock, where `multiagent` takes only the `coordinator` type.

```python
agent = client.beta.agents.create(
    name="Contract Reviewer",
    model="claude-opus-5-6",
    system="You review contracts. When you're asked to review more than a few contracts, start a workflow run that reads them in parallel and combines the findings. Review one or two contracts yourself, without a run.",
    tools=[
        {
            "type": "agent_toolset_20260401",
            "configs": [
                {"name": "web_search", "enabled": False},
                {"name": "web_fetch", "enabled": False},
            ],
        },
    ],
    multiagent={"type": "multiagent_20261001", "workflows": {"type": "enabled"}},
)
```

**`system`.** This prompt carries the steering. No API call starts a run; the agent reads the work described in a `user.message` and determines for itself whether a run is warranted and when. The prompt draws the line between a stack of contracts and one or two. The same guidance can go in the message.

**`tools`.** Contract review does not use the web, so `web_search` and `web_fetch` are switched off. Permission policies apply to tool calls made by a run's agents, never to launching the run.

**`workflows`.** Enabling it lets the agent write a workflow, meaning a program that runs many agents in phases and combines their results. The server executes it in the background as a workflow run, during which the reviewer can keep working or end its turn.

**What the listing leaves unsaid.** With this type, `workflows` and `subagents` default to enabled and `advisor` defaults to disabled. The reviewer can therefore also delegate to subagents. A workflows-only variant adds one setting:

```python
multiagent={
    "type": "multiagent_20261001",
    "workflows": {"type": "enabled"},
    "subagents": {"type": "disabled"},
}
```